The Pylon integration for Claude connects Claude to Pylon's customer support platform. Its Claude Marketplace listing makes a two-part claim about what users get from it, worded as follows: "Stay on top of your support queue while connecting Claude's insights to real customer conversations." The first part concerns keeping up with the support queue, and the second concerns linking Claude's insights to actual conversations with customers.